**Permission handling in Claude Code 2.1.208 through 2.1.211**

Claude Code asks before it takes certain actions, and permission rules and modes decide when it asks. Three releases in mid-July 2026 adjusted this system in four places.

The first concerned where approvals are stored. When a user picks "always allow" at a prompt, Claude Code records a rule. Version 2.1.211 (July 15, 2026) began saving those rules at the repository root. As a result, an approval given inside a git worktree carried over to later sessions and to other worktrees.

The second concerned how rules are spelled. Version 2.1.210 (July 14, 2026) introduced a warning at startup for rules of the forms `Write(path)`, `NotebookEdit(path)` and `Glob(path)`. The forms to use in their place are `Edit(path)` or `Read(path)`.

Auto mode, which relies on a permission classifier, was the third area. In 2.1.210 the classifier's default model became Sonnet 5 for external sessions. That choice was validated on the first request of the session and then pinned for the rest of it.

The fourth change closed a gap around destructive commands. A catastrophic removal such as `rm -rf ~` already prompted in its plain form. Version 2.1.208 (July 14, 2026) extended the prompt to such removals in commands containing `$(…)`, backticks or `<(…)`. The prompt applied in auto mode and also under `--dangerously-skip-permissions`, so neither mode let these commands run without a prompt.

To see which of these changes an installation includes, check its version:

```bash
claude --version
```